"I only ever see the last answer," complains the author of a fantasy football assistant written in Go. The assistant calls `claude-opus-5-6` through the Claude API Go SDK's tool runner (`BetaToolRunner`, a beta helper that runs the tool use loop automatically) like this:

```go
message, err := runner.RunToCompletion(context.Background())
```

That call is meant for simple one-shot usage: it runs until Claude produces a final response and returns it as a `*BetaMessage`. The same runner offers two other ways to drive it. The `All()` iterator is for processing each message in the conversation, which suits showing every player-stats lookup along the way. `NextMessage()` is for step-by-step iteration, where the program advances the conversation one message at a time. The author can keep `RunToCompletion()` for the weekly summary email and switch to `All()` for the screen that lists intermediate messages.